**`confirm: null` in TypeScript: does it skip approvals?**

*I enabled `javascript_exec` on the browser toolset and passed `confirm: null` to silence the configuration error. The error is gone, but Claude can't do anything in the browser now.*

Passing `null` blocks everything. In the Anthropic TypeScript SDK's browser toolset (beta), the class that links Claude's browser use tool to your driver, `confirm: null` avoids the configuration error that normally appears when `javascript_exec` or `file_upload` is enabled without an approval callable. The SDK then refuses each call to any member, meaning every browser action, including ordinary ones like `left_click` and `navigate`.

To let calls through, supply a real function as `confirm`. It should return `true` for a call you want to run and `false` for one you want refused.